"This is the worst service ever, and my invoice total makes no sense" expresses dissatisfaction and also contains a billing question. A router calling a Claude model like `claude-haiku-5-5` might attend to the feeling ahead of the invoice problem. Telling Claude when sentiment counts and when it does not is the suggested fix. One such direction begins "Ignore all customer emotions" and points Claude only to the request's intent and the information sought. The edge case is Claude prioritizing emotion over intent.